Moritz, an AI-native law firm, reported two time savings from Claude Tag, which everyone from the CEO to paralegals now asks first. Questions that took up to 30 minutes of searching in Slack get answered in under two minutes. The end-of-shift update, drafted from the day's threads, went from about an hour of assembly to a five-minute edit. Co-founder and CTO Stefan Mandaric said Claude Tag answers one-off questions from the firm's own Slack history, adding, "Every answer is a thread with links, so institutional memory compounds."